**Q: I'm new to this. I built a remote MCP server and want Excel users on our Foundry deployment of Claude to log in to it. How does the add-in figure out where to send people to sign in?**

It reads metadata that your server publishes, and you can provide it in either of two ways. Your MCP server can name its authorization server in OAuth protected-resource metadata, as defined in RFC 9728. Alternatively, it can serve authorization-server metadata, as defined in RFC 8414, on its own origin at this path:

```
/.well-known/oauth-authorization-server
```

One of the two is required for any connector that offers "Connect" in the Claude Office add-ins on a third-party platform such as Microsoft Foundry.